On Monday a fund administrator reports that one of the team's connected tools is absent from the Claude Office add-in. No error appeared. The admin who edited the configuration on Friday needs to know where to start looking.

Anthropic's claude-for-msft-365-install bootstrap guide says to check that connector's templates first. Each connector is an entry in `mcp_servers`, and its `url` and `headers` values can hold `{{key}}` placeholders that the add-in fills from config. When a `{{key}}` has no value, because of a typo or because the key was never set anywhere, the add-in skips that connector without showing an error.

The admin should read every `{{...}}` in the missing entry, check its spelling, and confirm that the key exists in at least one layer of the merged config: the manifest params, the user's extension attrs, or the response from the bootstrap endpoint.